A bioinformatician building a container for her team's binder project has added the generators and predictors. She now needs the smaller utilities that compare and score the resulting models, and one score name is new to her.

The Binder Gauntlet guide, from Anthropic's `anthropics/life-sciences` repository, lists an analysis group of tools. It consists of TM-align or US-align, DockQ, DSSP, freesasa or another solvent-accessibility library, Biopython, and an ipSAE script. Two entries leave her a choice: either alignment program satisfies the first, and a different solvent-accessibility library can stand in for freesasa.

The unfamiliar item is ipSAE, which is the interface predicted-aligned-error score of Dunbrack, 2025. As with the other tools, the guide says to install these before the session starts, each from its own repository.